**Q: I'm browsing Anthropic's anthropics/knowledge-work-plugins repo and found a skill called source-management. What is it for?**

It belongs to the Enterprise Search plugin, which searches a company's connected tools, such as email, chat, documents and wikis, from one query. The source-management skill looks after those tools, which are connected as MCP sources. It has four jobs: detecting which sources are available, guiding users to connect new ones, handling the priority ordering of sources, and managing awareness of rate limits. Its file is `enterprise-search/skills/source-management/SKILL.md`, and the frontmatter marks it as not user-invocable:

```yaml
name: source-management
user-invocable: false
```